**Q: We're just getting started, and our export folder holds a couple of weeks of data. Will the morning pulse dashboard show any history on day one, or does the trend start empty?**

It opens with history. Claude for Manufacturing's morning-plant-pulse skill back-fills, meaning it writes day records for earlier production days, on the first run only. When the exports span several production days, the run that creates the dashboard writes a record for every day that the planning, production and downtime exports fully cover. A day they cover only partly is written with `data_complete: false`, so it appears as a gap and not as a bad day. After that first run, each later run writes only its own day.